**`document` blocks as Claude API tool output**

A `document` block can sit in the `content` list of a `tool_result`, the block that hands a client tool's output back to Claude. It can be combined with `text` blocks, as can an `image` block such as `{"type": "image", "source": {"type": "base64", "media_type": "image/jpeg", "data": "..."}}`. The plain-text document below follows a short text block. Computer use and browser use member results are an exception and do not accept documents.

```json
{
  "type": "tool_result",
  "tool_use_id": "toolu_01A09q90qw90lq917835lq9",
  "content": [
    { "type": "text", "text": "The weather is" },
    {
      "type": "document",
      "source": { "type": "text", "media_type": "text/plain", "data": "15 degrees" }
    }
  ]
}
```